**The `@tool` contract: mock data or real API**

`@tool`, the decorator that defines tools in the Claude Agent SDK for Python, has the same contract whether the tool returns mock data or calls a real API. Anthropic's Agent SDK workshop uses mock data in all its tools for two reasons: it teaches SDK patterns rather than integrations, and real APIs flake, rate-limit and change. Taking one of those tools to production means swapping the mock implementation for a real API call, while the agent code stays as it is.